A travel startup's fare provider starts failing in the middle of a booking conversation. Meilin, the backend engineer, has a second implementation of her `search_fares` tool that uses a backup provider. Claude has just asked for a fare search in the message her loop is handling, and she wonders whether that request will still hit the broken provider.

With the Anthropic Go SDK's tool runner, she passes the replacement to `AddTools`:

```go
runner.AddTools(backupSearchFaresTool) // also named "search_fares"
```

Two things happen at different moments. The model receives the tool's full definition with the next request. The runner itself switches straight away: the new tool runs in place of any earlier tool of the same name. The call that the model already made in the current message therefore runs the backup version. Her requests must include the `inline-tools-2026-09-15` beta in `Betas`, since the runner does not add it.